**Q: We originally pushed our Claude Desktop settings for Claude for Government as a per-user macOS profile. Some Macs now have a device-wide one too. Can we just leave both and let them combine?**

Don't rely on that. Copy all the keys from the user-level profile into the computer-level profile, also called the machine profile, which is installed for the whole computer rather than for one user account. Timing matters on a Mac that has both: make the copy before Claude Desktop updates, because newer versions ignore the user-level profile. The intended setup is a single machine profile in the `com.anthropic.claudefordesktop` domain that holds every key, including the connection keys `bootstrapUrl`, `disableDeploymentModeChooser`, and `deploymentMode`.